**Call agenda: what to raise with your Anthropic account team about EFS**

Several steps toward Enterprise Frontier Safeguards (EFS), a beta offering, on Claude Platform on AWS go through your Anthropic account team. This agenda gathers them into one conversation.

1. **Do we already have access?** If the account team has already given your organization access, you can skip accepting the terms. If not, remember that only eligible organizations can get EFS, and an organization that Anthropic hasn't approved has to apply first.

2. **Here are the programs we use.** Bring a list of the Anthropic access programs that your organizations take part in, because some of them can't be combined with EFS. The Cyber Verification Program can. Anthropic support also takes this information.

3. **Is the PHI record on file?** Besides accepted terms, access requires Anthropic's record that your organization doesn't process protected health information (PHI). The Verification Portal may ask about PHI, and then you follow its prompts. When it doesn't ask, the account team adds the record at your request. Decide beforehand, since the record rules out HIPAA readiness for the organization. Don't give this confirmation for your current organization if your company has both a Business Associate Agreement and Legacy Zero Data Retention.

4. **Where is Access Transparency on?** This feature records Anthropic personnel access to the data it covers and can't be switched off. The account team can name the organizations and workspaces that have it.

5. **Why are we still locked out?** Check the portal's **Enterprise Frontier Safeguards** card first. **Apply** means an application is needed. **View** means your company applied already, so click **Finish setup** on the application's page if it's shown, or wait for the decision. Raise the matter with the account team or support when the portal won't open or none of these cases fits.